Staying below major version 2 is what keeps the Anthropic Python SDK from defaulting to API version `2026-10-21`, a version unsupported on Amazon Bedrock by Claude models numbered 4.6 or lower. A Python project targeting those models on the `bedrock-runtime` endpoint therefore adds an upper bound when it installs the `anthropic` package with its `bedrock` extra:

```bash
pip install -U "anthropic[bedrock]<2"
```